**Q: I just got a set of team portraits back and they need some cleanup. Someone told me the Adobe plugin for Claude can work on headshots. True? And what would I even type?**

That is true, according to the plugin's listing. The plugin is called Adobe for Creativity, and its page in the Claude marketplace names "Polished headshots" first among the things it can be used for. The suggested prompt is:

"Use portrait refinement to edit these headshots."

The request names portrait refinement as the method and refers to headshots in the plural, which fits the listing's statement that the plugin can edit multiple assets at once. Adobe for Creativity brings together Adobe Creative Cloud tools for images, vectors, design, and video.